Hannah, an operations assistant at a language school, has created a Server-to-Server OAuth app in the Zoom Marketplace. Her developer now asks her to switch on live event delivery and send over the address that Zoom produces.

The WebSockets skill in the partner-built Zoom plugin for Claude, in Anthropic's knowledge-work-plugins repository, gives the steps for enabling a WebSocket subscription, which is a prerequisite for connecting. Hannah opens the app and goes to **Feature** → **Event Subscriptions**. She adds an Event Subscription and selects **WebSockets** as the method type. Next she selects the events to subscribe to, for example `meeting.created` for a scheduled meeting or `meeting.started` for a meeting that begins. When she saves, an endpoint URL is generated, and that URL is what her developer is waiting for.